**Worked example: a cure notice for "three lots delivered"**

Suppose an intake for a goods dispute says "three lots delivered," no seed doc (a provided template letter) exists, and counsel runs /demand-draft from the litigation-legal plugin in Anthropic's claude-for-legal repository.

*Outline.* Claude takes the breach/cure notice skeleton: parties and agreement with effective date; the obligation allegedly breached, by section and in plain language; the breach with facts, dates and evidence; the specific cure and cure period (contractual or reasonable); consequences such as termination, damages and contract remedies; preservation of rights; signature block.

*Framework.* Multiple deliveries point to the skill's default, U.C.C. § 2-612, rather than § 2-601 or § 2-711. Per the skill, § 2-612 allows rejecting an installment only if its value is substantially impaired and the nonconformity cannot be cured, and allows treating the whole contract as breached only if the whole contract's value is substantially impaired. The primary citation reads:

```
[CITE: U.C.C. § 2-612 — installment contracts; substantial impairment of the installment]
```

Sections 2-711 and 2-712 (cover) are cited as remedies.

*Uncertainty.* The intake does not confirm whether the contract called for separate lots, so Claude flags it:

```
[VERIFY: is this an installment contract under § 2-612, or a single-delivery contract split into lots by shipping convenience?]
```

If it proves to be single-delivery, § 2-601 perfect-tender framing applies.

*Signer note.* A `[SIGNER NOTE:]` block above the draft says: "This letter is drafted under U.C.C. § 2-612 (installment contracts), not § 2-601 (perfect tender). The two have materially different breach standards. Confirm the contract's delivery structure supports installment-contract characterization before sending."